The LeanData MCP lets admins use Claude to find out what happened to a record in LeanData. According to the plugin's Claude marketplace listing, an admin can get an explanation of how the record was routed, follow its history, and confirm that a notification or a meeting actually happened.